Kwame's analytics startup has sold to small local shops so far. He is now approaching his first contracts with large companies and is looking at customers abroad, and he wonders how to get ready for outsiders examining his product's defenses.

According to Anthropic's Founder's Playbook for building an AI-native startup, the Launch stage is the moment for this preparation. Launch is the phase when a startup hardens its infrastructure and builds a company around the product. For founders approaching enterprise contracts or international markets, the playbook says the Claude Code security scan can help prepare for an independent security assessment.

The scan checks the codebase against the compliance frameworks and standards the target market requires, and the playbook says it surfaces vulnerabilities and compliance gaps. The playbook presents the scan as preparation for the independent assessment that Kwame would then undergo.